# The `open_telemetry` key in the Anthropic Ruby SDK

Tracing options in the Anthropic Ruby SDK are grouped under one name, `open_telemetry`. OpenTelemetry is the tracing framework that records operations as spans, and the SDK reports its Claude API calls through it. The name appears when a client is constructed and again when a single request is sent, and it takes a different value in each use.

## As a hash on the constructor

`Anthropic::Client.new` accepts `open_telemetry:` with a hash of settings for that client. The `tracer_provider:` key names the tracer provider, the object through which spans are created, and `OpenTelemetry.tracer_provider` is a typical value. The `traces:` key holds a further hash. The content mode setting belongs in that inner hash, one level down, and its value is a Ruby symbol.

```ruby
client = Anthropic::Client.new(open_telemetry: {tracer_provider: OpenTelemetry.tracer_provider, traces: {content_mode: :content}})
```

## As `false` on the constructor

Giving the same option the value `false` in place of a hash switches OpenTelemetry tracing off for the client being built.

```ruby
quiet_client = Anthropic::Client.new(open_telemetry: false)
```

## As a hash inside `request_options`

A conversation ID is set per request. The call's `request_options:` argument contains its own `open_telemetry` hash, which holds `conversation_id`.

```ruby
message = client.messages.create(
  model: "claude-opus-5-6",
  max_tokens: 1024,
  messages: [{role: "user", content: "Hello, Claude"}],
  request_options: {open_telemetry: {conversation_id: "conv_42"}}
)
```

## Summary of the forms

| Written on | Value | Purpose |
|---|---|---|
| `Anthropic::Client.new` | hash with `tracer_provider:` and `traces:` | configures tracing for the client |
| `Anthropic::Client.new` | `false` | turns tracing off for the client |
| `request_options:` | hash with `conversation_id:` | passes a conversation ID for one request |